Create Tunnel Certificate is an endpoint of the Claude API, called as `POST /v1/tunnels/{tunnel_id}/certificates`. Its job is to register a public CA (certificate authority) certificate on the tunnel named in the path. The endpoint is part of the Tunnels API, which is in research preview. Anthropic may change that API without a deprecation period, so an integration that calls this path should expect its behavior or shape to shift.